Baraka's organization never configured a central OpenTelemetry collector. He saved a value months ago to turn off telemetry export in terminals, and after a Claude Desktop update a colleague asks whether the app's Code sessions obey it too.

The value is in the JSON on the Enterprise Admin Console's **Claude Code** page:

```json
{
  "env": {"CLAUDE_CODE_ENABLE_TELEMETRY": "0"}
}
```

In Claude Desktop 20.24353.0 or later, Code sessions follow `CLAUDE_CODE_ENABLE_TELEMETRY` and the `OTEL_LOG_` variables that are set to `0` in this JSON, under three conditions. The organization hasn't set `otlpEndpoint`. The session runs outside SSH and WSL. The computer's Claude Code managed settings don't set the same variable.

Baraka has no `otlpEndpoint`, so local Code sessions on updated computers follow his value. He tells the colleague that SSH and WSL sessions are outside this rule, as are laptops whose managed settings set that variable.